A mobile developer named Tomás is tidying up finished work when the app stops him with a question about edits he never committed. In a second task, Claude has opened a pull request, and some brand-new test fixtures were never added to Git.

Both cases concern archiving a session that runs in a Git worktree, an isolated copy of the project, in the Code tab of Claude Desktop. When Desktop asks about uncommitted changes, **Archive anyway** discards them. If Tomás wants those edits, he cancels and commits them.

The second task is riskier because he may get no question at all. When a worktree's only changes are untracked files, Desktop can delete them without asking once a pull request that Claude opened in the session merges. Tomás needs to commit the fixtures he wants before that pull request merges.